**Review checklist for a listener in the email-agent demo**

A listener in the email-agent demo (Anthropic's claude-agent-sdk-demos repository) is a TypeScript file whose handler filters an email event and then acts through a `ListenerContext`. The best practices in the demo's listener-creator skill translate into these review questions.

**Does it leave early?** An email that fails basic criteria, such as the sender, should cause an immediate return:

```typescript
if (!email.from.includes("example@email.com")) return;
```

**Is the ID clear?** The `id` in the config should be unique and should describe what the listener does.

**Are failures handled?** Context method calls like `context.archiveEmail(emailId)` or `context.notify(...)` belong inside try-catch where that is appropriate.

**Is the classification fast?** For AI classification through `context.callAgent()`, the skill recommends `model: "haiku"`. It names the model only by that value and puts typical classification time at less than 1 second. The method also accepts `"sonnet"` and `"opus"`.

**Does it notify too often?** A notification should go out only when something is truly important.

**Was the nearest template consulted?** Four files cover common patterns. A general classifier can be compared with `templates/ai-classifier.ts`, which the skill recommends above the others. An urgency detector corresponds to `templates/urgent-watcher.ts`, which uses AI for the detection. Newsletter archiving is shown in `templates/auto-archive.ts`, and package tracking with status extraction is shown in `templates/package-tracker.ts`.